Two colleagues at a real estate agency disagree about a lease summary Claude wrote. The accountant likes it because rent and deposit are up front, while the facilities manager says it neglects repair duties. Their manager asks for one score to settle the matter.

The Claude Cookbook guide "Summarization with Claude" warns that judging summary quality is hard. A document can be summarized in many ways, different summaries may be equally valid, and the aspects that matter depend on the use case. Automated measures such as ROUGE scores are useful but limited in capturing coherence, factual accuracy and relevance.

The manager should therefore decide who the summary serves and what it must contain before scoring anything. The guide recommends a combination of techniques tailored to the task, drawing on automated metrics, regular expressions and task-specific criteria.